**Both `GOOGLE_CLOUD_PROJECT` and `ANTHROPIC_GOOGLE_CLOUD_PROJECT` are set in my container, to different projects. Which does the client for Claude Models on Google Cloud (Anthropic managed) use, and what URL results?**

`ANTHROPIC_GOOGLE_CLOUD_PROJECT` is read first, so it decides, unless you passed a project when creating the client. `GOOGLE_CLOUD_PROJECT` comes second. With neither set, the SDK client (in beta) uses the project that Application Default Credentials reports, which works only when the credential type carries a project.

For the URL, the client reads `ANTHROPIC_GOOGLE_CLOUD_BASE_URL`. When that is unset, it derives the base URL from the project, location and workspace ID, for example:

```text
https://claude.googleapis.com/v1/projects/{project}/locations/global/workspaces/{workspace}/invoke
```

The similarly named `ANTHROPIC_BASE_URL` is ignored by this client.